**`claude_code_web_enabled`**

`claude_code_web_enabled` is the update type for an organization's Claude Code cloud sessions setting. In the Compliance API activity feed, fetched with `GET /v1/compliance/activities`, it is an entry in the `updates` array of a `claude_organization_settings_updated` activity. The optional fields `current_value` and `previous_value` give the state after and before the change, each as a boolean or null.

```json
{ "type": "claude_code_web_enabled", "current_value": true, "previous_value": false }
```